When a Claude API reply ends because it ran into the output limit set on the request, the developer should raise the limit or switch to streaming. That case shows up in the response as `stop_reason: "max_tokens"`, named after the `max_tokens` request parameter. Two other endings carry their own labels in the same field: a response that Claude completed on its own is marked `"end_turn"`, and one that ended on a custom stop sequence is marked `"stop_sequence"`.